The compliance-check skill, found at legal/skills/compliance-check/SKILL.md in the anthropics/knowledge-work-plugins GitHub repository, is part of Anthropic's Legal Productivity Plugin for in-house legal teams. It sets out a four-step intake for data subject requests, which are requests from individuals about the personal data an organization holds on them. The steps, in order, are to identify the request type, identify the applicable regulation or regulations, verify the requester's identity, and log the request. The skill assists with legal workflows but does not provide legal advice.